**Briefing: the Engineering Spikes plugin**

Engineering Spikes is a plugin that appears in the Claude marketplace on claude.com, at the address https://claude.com/marketplace/plugins/engineering-spikes. Its maker is given as Lex from SigmaStudioz, and the entry carries the label "Anthropic verified."

The listing describes the plugin this way: "Plan timeboxed engineering spikes, trace evidence to decisions, and deliver separate stakeholder and technical documents for Confluence." That sentence names three jobs.

1. **Planning.** The plugin is meant for planning engineering spikes. In software teams, a spike is a short investigation run to answer a technical question, and "timeboxed" means that the investigation has a fixed limit on how long it may take.
2. **Tracing.** The second stated job is to trace evidence to decisions, which means connecting what was found to the choice that was made.
3. **Delivering.** The third job is producing written output. The listing specifies separate documents, a stakeholder document and a technical document, instead of a single combined write-up. The destination it names is Confluence, a workspace where teams keep documentation.

Two names are attached to the entry, and they play different roles. Lex from SigmaStudioz is credited as the one who made Engineering Spikes, while Anthropic's name appears in the "Anthropic verified" mark. The three capabilities above are the claims of the marketplace listing.